**Building a remove button for uploaded photos**

A recipe app lets cooks photograph their fridge contents, and Claude suggests meals through the Claude API. The developer is adding a remove button to tidy up old photos and goes looking for a way to delete images previously sent inside requests.

Images passed to Claude that way cannot be deleted. Anthropic's API and data retention documentation explains how long they are kept. The exception is the Files API, where an image is uploaded once and then referenced by its `file_id` in as many requests as needed. Anything uploaded there can be deleted there.

The developer moves photo uploads to the Files API and ties the button to deleting the stored file. Amazon Bedrock and Claude Models on Google Cloud (Google managed) accept only base64 sources, so this design does not carry over. Anthropic does not train models on uploaded images.